One prompt addition exists for cases where latency needs hold Claude Opus 4.8 at `low` effort and its reasoning on complex problems looks thin:

```text
This task involves multistep reasoning. Think carefully through the problem before responding.
```

Without that latency constraint, rewording the prompt is not the recommended route. The better change is to the effort parameter, which trades capability against speed and cost: move it up to `high` or `xhigh`.